Can a client tell the beta Claude Tag API (Claude Enterprise organizations only) to update a setting only if nobody has touched it since the client's read? It can't, because no request takes a precondition. An edit made between your read and your write, to a setting or to a Bundle's instructions, is overwritten by yours, which is last-write-wins behavior. An edit that arrives during your request is different: your request can then end in a `409` conflict error.